A missing audit log entry after a sign-out request doesn't prove that nothing happened. In a Claude Enterprise organization, the beta Admin API request that signs a member out everywhere can stop partway, and the audit log leaves those requests out. An organization with the Compliance API can still find the attempt in its Activity Feed, where the interrupted request appears with the field `completed` holding the value `false`.